A DevOps engineer raises the spending limit on a stalled agent that reads and writes files in Amazon S3. The call returns success, yet no output appears in the bucket, and she wonders where to look.

Her session in Claude Managed Agents on Amazon Bedrock (beta) has an `s3_mount` resource. In a session with an `s3_mount` or `s3_object` resource, a `budget` change through Update Session (`POST /anthropic/v1/sessions/{session_id}`) restarts the work that the budget stopped, and that restart also starts the sandbox if none is running. The update still succeeds when the sandbox does not start, so a successful response does not prove the sandbox is up.

She should read the session's `session.error` events. In such a session they report a failed mount, a failed copy, or a `working_directory` that cannot be created, and they can report other causes too.